**How to switch self-hosted Claude Managed Agents environments to Agent Sandbox `v1beta1`**

These are the first three of six steps that move self-hosted Claude Managed Agents sandboxes on Google Kubernetes Engine (GKE) from the Agent Sandbox add-on's `v1alpha1` API to `v1beta1`. The commands assume the namespace and Helm release `cma`.

**1. Have GKE serve both APIs.** Upgrade a cluster older than 1.36.3-gke.1767000 to that version or a later 1.36 version. The upgrade closes a door: rolling back to release 0.16.0 or earlier takes GKE 1.35, and GKE can't return there. Test for the new API:

```bash
kubectl -n cma get sandboxes.v1beta1.agents.x-k8s.io,sandboxclaims.v1beta1.extensions.agents.x-k8s.io,sandboxtemplates.v1beta1.extensions.agents.x-k8s.io,sandboxwarmpools.v1beta1.extensions.agents.x-k8s.io
```

Move on the moment it returns without an error. A `conversion webhook` error during the first few minutes calls for a retry.

**2. Edit the values.** Open each environment's sandbox values file, `cma-values.yaml`. Delete `gke.sandboxAPIVersion` if it's there, and confirm that any `image.tag` or `image.references` agrees with the release your server runs.

**3. Switch each environment.** Work from the top directory of the server's release archive:

```bash
kubectl -n cma delete sandboxwarmpools --all
helm upgrade cma kubernetes/chart --namespace cma -f cma-values.yaml --wait
kubectl -n cma rollout restart deployment
```

The first line removes the warm pools, the second upgrades the sandbox chart, and the third restarts the dispatcher (the process that polls the server for work) along with any egress gateway. Substitute each environment's own namespace, Helm release, values files, and `--set` options.

Don't go further until the upgrade succeeds. When the sole failure is a conflict on `.spec.replicas`, run the step again with `--force-conflicts` on the `helm upgrade` command.

Three steps remain: storing every object as `v1beta1`, recording `v1beta1` as the only stored version, and updating owner references.